A small object that appears and then disappears under `verify/`, `safeguards-data/verify/` or `transcripts/test-setup/` in an Enterprise Frontier Safeguards (EFS) S3 bucket matches what "Test setup" and later checks do, with the last folder used by the check for transcripts. Those checks also read the bucket's configuration and try the roles, and some attempts are refused by design. To see which role and source identity made a delete, enable CloudTrail data events for the bucket. Files removed by lifecycle expiry will not show up there.